**One token for flagged messages in several workspaces**

Say two Safety Cases from Anthropic arrive for different workspaces in the same Claude Console organization. On Claude Platform, you don't need a separate credential for each to read their flagged messages, because the access token spans every workspace in its organization, whichever workspace you got it for. You must hold the organization's admin role to obtain it. The scope to ask for, when reading messages through the beta Safety Cases API, is `flagged_messages:read`.